**Q: Does `effort` go inside the `thinking` dict, where `budget_tokens` used to live? My Claude Sonnet 4.6 call in Python has `thinking={"type": "enabled", "budget_tokens": 10000}` and `max_tokens=16000`, and I'm porting it to Claude Sonnet 5.6.**

It goes in a separate parameter, `output_config`. The `thinking` dict loses the budget and switches to the adaptive type, while `max_tokens` stays at 16000:

```python
client.messages.create(
    model="claude-sonnet-5-6",
    max_tokens=16000,
    thinking={"type": "adaptive"},
    output_config={"effort": "medium"},
    messages=[{"role": "user", "content": "..."}],
)
```

`medium` is a starting point and not a conversion of 10,000 tokens, so test it against another level or two from `max`, `xhigh`, `high` and `low`. To keep receiving thinking text on Sonnet 5.6, also set `display` to `"summarized"` in the thinking configuration.